**Decision guide: does my plan cover what I want from Claude's voice mode?**

Voice mode lets you talk to Claude aloud and hear it reply. Some parts of it are open to everyone, while others depend on the subscription.

**If you only want to talk with Claude,** any plan works. Free, Pro, Max, Ultra, Team, and Enterprise all include voice mode.

**If you are deciding which device to use,** prefer your phone. Voice mode is available in Claude Mobile on iOS and Android, in Claude Desktop, and on the web, but the phone is where it is built to work best. An Apple Watch is another way to talk with Claude.

**If you want Claude to produce something while the conversation continues,** such as a presentation, you need Pro, Max, Ultra, or Team. On those four plans you can hand Claude a task by voice and keep talking while it works. Tasks in voice mode aren't available on Free or Enterprise plans, or in Claude for Apple Watch.

**If your questions are hard ones,** voice mode remains an option, because it can use the same Claude models that text chat uses. Which models you get follows your plan. Voice mode begins with whichever model you last used in text chat and automatically switches to that model's latest generation, so a person who last typed to Opus starts on the latest generation of Opus. The same applies to Sonnet or Haiku. Claude Fable is not currently available in voice mode.

**If you are watching your usage,** include spoken conversations in the count. They count toward the regular usage limits set by your subscription plan.